**Q: I know absolute paths are bad in a Claude Code plugin, but `./scripts/...` in a command or `~/plugins/...` should be fine, shouldn't they?**

Neither is fine. The plugin-structure skill in Anthropic's plugin-dev plugin puts three kinds of path on its "Never use" list:

- Hardcoded absolute paths, such as `/Users/name/plugins/...`
- Paths relative to the working directory, such as `./scripts/...` in commands
- Home directory shortcuts, such as `~/plugins/...`

For references to files inside the plugin, use the `${CLAUDE_PLUGIN_ROOT}` environment variable instead, as in `bash ${CLAUDE_PLUGIN_ROOT}/scripts/run.sh`. The skill's reason is that plugins install in different locations depending on the installation method, operating system conventions and user preferences.